A first dream in Claude Managed Agents is best kept small. Each dream accepts 1 to 100 sessions alongside the memory store it reorganizes, and its cost climbs roughly linearly as sessions become more numerous or longer. The recommended approach is therefore to begin with a small batch, look at how well Claude curated the output store, and increase the batch only once the quality is satisfactory. Dreams are in research preview.